"Claude Example Analytics" is not allowed, nor is a spelling that imitates "Claude" or "Anthropic" at the start, nor any wording that places "official" beside those two names. Moving the product to the front, giving "Example Analytics for Claude", fits the rules and tells approving customers which product is asking. These rules govern the **Name** field of an OAuth app created in the Claude Console for Linked billing, which is in beta.